The longest word target in the nine-section company research document, 1,000-1,400 words, goes to Management Team. Company Overview, Company History and Industry Overview each get 800-1,200 words. Products & Services and Competitive Landscape each get 700-1,000, Risk Assessment gets 600-900, and the two shortest, Customers & Go-to-Market and Market Opportunity, get 500-700 apiece. These targets are set by Step 7 (Synthesis and Writing) of Task 1, Company Research, in the initiating-coverage skill from Anthropic's financial-services GitHub repository.